# Glossary: Safety Cases permissions on Claude Platform on AWS

**Safety Cases API.** This is the API that a team uses to review messages flagged by automated safety monitoring. Four IAM actions in the `aws-external-anthropic` namespace decide who can use it.

**`RevealAccountComplianceReviewCases`.** Holding this action permits listing cases with `GET /v1/compliance/review/cases` and fetching one with `GET /v1/compliance/review/cases/{id}`.

**`RevealAccountComplianceReviewNotices`.** One route falls under this action: `GET /v1/compliance/review/notices`.

**`RevealAccountComplianceReviewItem`.** The route is `GET /v1/compliance/review/items/{id}`. No other Safety Cases action authorizes reading the prompts and responses of flagged messages.

**`RespondToAccountComplianceReviewCase`.** This action authorizes `POST /v1/compliance/review/cases/{id}/respond`. Sending a response closes the Safety Case.

**Account-scoped.** The term describes an action that must be granted with `Resource: "*"`. All four actions above are account-scoped, and no policy can restrict them to the cases of a single workspace or region. They should go only to principals trusted with every Safety Case and flagged message in the organization.

**`Get*` and `List*`.** These wildcards mark the read-only boundary for the platform's actions, but they do not reach Safety Cases. In an `Allow` statement they grant none of the four actions, and in a `Deny` statement they block none of them.

**`AnthropicFullAccess`.** Among the managed policies, only this one includes the Safety Cases actions.

**`ListComplianceActivities`.** This related action reads the Compliance API's Activity Feed and is distributed differently. Any managed policy that carries the `List*` wildcard includes it.